**`inferenceFoundryAuthFlow` as a fallback from the broker**

`inferenceFoundryAuthFlow` selects how Entra ID sign-in runs in Claude Desktop on 3P with Microsoft Foundry, with the values `device-code`, `browser` and `broker`. If a device cannot meet the requirements of the OS identity broker, set the key to `browser` for that device instead of `broker` to unblock it. The browser flow needs `http://127.0.0.1/callback` registered under **Mobile and desktop applications** on the app registration.